A platform engineer at a furniture retailer keeps a deploy script that changes the company's support agent. The script first looks up the agent just to learn which version it is on, then sends the change together with that number. She wonders whether the lookup is really needed.

In the Claude Managed Agents API it is not required. `agents.update` treats the agent's current version as an optional concurrency key rather than a mandatory one. She can leave the version out and update the agent in one step, which removes the round trip from her script. Because the field is optional rather than gone, she can still supply the current version whenever she wants it to act as a concurrency key.

The behavior is part of the Managed Agents beta and uses the standard header `managed-agents-2026-04-01`, passed in the Python SDK as `betas=["managed-agents-2026-04-01"]`.